Input token management, agent-loop efficiency and output token management are steps three, four and five of the Claude Cookbook's cost checklist for the Claude API. Input token management means letting the model discover context via tools. Agent-loop efficiency means keeping multi-turn context from compounding. Output token management means handing the model tighter generation constraints.